The `agent` field of a Claude Managed Agents session determines which agent config the session runs. Passed as a string, it selects the agent's latest version. An object pins a specific version:

```
{"type":"agent","id":…,"version":N}
```

A third form gives per-session overrides:

```
{"type":"agent_with_overrides","id":…}
```

To that object the developer adds any of `model`, `system`, `tools`, `mcp_servers` or `skills`. Each field passed replaces the agent's in full, and the agent itself and its version are unchanged.